# Code review: a restart loop for a Claude Code self-hosted runner

A team on the public beta of Claude Code self-hosted environments (Team and Enterprise plans) supervises its runner, the process that serves cloud sessions on the team's own infrastructure, with a shell loop. In both versions, `launch_runner` and `notify_team` stand for the team's own functions.

Submitted version:

```bash
while true; do
  launch_runner
  if [ $? -ne 0 ]; then sleep 60; fi
done
```

**Comment 1: the exit code can't drive the wait.** The runner sets aside no exit code for errors that repeat on every start. A configuration error, such as an unsupported combination of flags, exits with the same code as a failure that can clear by itself, such as the API staying unreachable through the runner's own retries. Measure how soon the runner exited, and read its output to learn why.

**Comment 2: let the wait grow.** Begin at five seconds. Double the wait after each run that ended within a minute, up to five minutes, and return to five seconds after a run of a minute or more.

**Comment 3: nobody gets told.** A supervisor should alert someone when quick exits keep happening.

**Comment 4: disk reuse.** For production, `launch_runner` should start the runner on a fresh disk, in a new container or VM, every time.

**Comment 5: scope.** Keep on-demand runners out of this loop. Their work order is single-use, so they must not be restarted.

Revised version:

```bash
delay=5
while true; do
  started=$(date +%s)
  launch_runner
  ran=$(( $(date +%s) - started ))
  if [ "$ran" -ge 60 ]; then delay=5; fi
  sleep "$delay"
  if [ "$ran" -lt 60 ]; then
    delay=$(( delay * 2 ))
    if [ "$delay" -ge 300 ]; then delay=300; notify_team; fi
  fi
done
```